Where do async tools and a budget go in the chain that describes a new Claude Managed Agents (beta) session? In the Anthropic Rust SDK they come last, after the two IDs have been set and the builder has been finished. A developer used to ending a chain with `.build()` will find it earlier here: `SessionCreateParams::builder()`, the agent, the environment, `.build()`, and only then the extras.

```rust
let base = SessionCreateParams::builder()
    .agent(&agent_id)
    .environment_id(&environment_id)
    .build();
let params = base
    .async_tools(BetaManagedAgentsSessionAsyncToolsParams::enabled())
    .budget(BetaManagedAgentsBudget::limit(cap)); // cap: amount in cents, "2500" = $25.00
```